**Default display name of a Claude Code session**

The default display name is a label that Claude Code gives an unnamed interactive session when it starts. It joins the working directory's name to a two-character suffix, as in `my-app-3f`. It shows up in listings of running sessions, such as `claude agents --json` output, until a name set by the user or a generated title replaces it. Before v2.1.341, it stays until the user names the session or accepts a plan. The default display name does not work as a resume handle.